**A teammate wants to watch my Claude Managed Agents run without touching code. Is there a URL I can send? Our API key isn't in the Default workspace.**

Send the Console session UI link, which shows tool calls and messages live with no event stream parsing:

```
https://platform.claude.com/workspaces/{workspace}/agents/sessions/{session.id}
```

For your key, `{workspace}` must be the workspace's ID. The value `default` works only when the API key belongs to the organization's Default workspace; for a session elsewhere it lands on a "Session not found" page, where a **Search workspaces** button can locate it. The session response does not carry the workspace ID, so copy it from the Console URL bar or keep it as a config value next to the API key. Printing the link after creation makes it easy to share during development.